Accounting teams that want to hand client accounting and production work to Meridian Starter, while working from Claude or Cowork, have a plugin listed for that purpose. It appears in the Claude plugin marketplace at claude.com/marketplace/plugins under the name Meridian Connector for Xero, with the one-line description "Delegate client accounting work to Meridian Starter from Claude or Cowork."